The skill what-if-the-theorist-built-this is the single item included in "What If the Theorist Built This", a plugin by Lex from SigmaStudioz in the Claude plugin marketplace on claude.com. According to its description, the skill tells Claude to find the one rule behind a family of related results. Claude is then to predict the new case from that rule before anything is built and to aim the cheapest test at the rule. The description also covers giving a plain-verdict review when one is asked for.